**Q: I finished the OAuth login in the MCP Inspector's browser UI. Where do I check which scopes my server actually gave me?**

Open the Connection Info panel in the MCP Inspector web client. After an OAuth flow with a remote MCP server, it lists five things: the authorization status, the client registration type, the client ID, the granted scopes, and the access token. The granted scopes answer your question directly. The registration type refers to how the Inspector identified itself to the authorization server; the Inspector supports dynamic client registration, a pre-registered static client, a Client ID Metadata Document, and an enterprise-managed identity provider. If the client was registered dynamically, the panel shows that client.